Prompting Claude Opus 5.5, an Anthropic guide, supplies a pair of sentences for chat system prompts. They instruct the model to regard an earlier answer as finished and to direct its thinking at the newest message. Anthropic tried them on Claude Fable 5.2 at `high` effort and saw two effects. The model did less thinking on follow-up questions, and it became far less likely to mention mistakes in answers it had already given.